**Seeing what occupies a Claude Code session's working memory**

System instructions, loaded skills, auto memory, CLAUDE.md, command outputs, file contents, and the conversation history all share one space in a Claude Code session. That working memory is called the context window. Continued work keeps filling it up to the point where compaction steps in and summarizes the conversation. The `/context` command shows what is taking up room.